Before leaving a repeated fix-and-test task running, a QA analyst wants a firm ceiling on how many rounds it can take.

The ralph-loop plugin for Claude Code enforces one through the `max_iterations` field in its state file, `.claude/ralph-loop.local.md`. The hook script `hooks/stop-hook.sh` compares it with the current `iteration` value:

```bash
if [[ $MAX_ITERATIONS -gt 0 ]] && [[ $ITERATION -ge $MAX_ITERATIONS ]]; then
  echo "🛑 Ralph loop: Max iterations ($MAX_ITERATIONS) reached."
  rm "$RALPH_STATE_FILE"
  exit 0
fi
```

Both conditions must hold: `max_iterations` is greater than 0, and `iteration` is greater than or equal to it. The script then prints the message, deletes the state file and exits 0, which ends the loop. When `max_iterations` is 0, this check is skipped, so the analyst needs a positive number such as `max_iterations: 10` to get a ceiling.